**Experienced pipeline dev, skeptical: will Claude Sonnet 5 improvise on my carefully tuned extraction prompts? Downstream jobs choke on surprises.**

Claude Sonnet 5 leans the opposite way. It interprets prompts literally and explicitly, particularly at lower effort levels, and it does not infer requests you didn't make or stretch an instruction from one item to others. The benefit is precision.

Because of that, Claude Sonnet 5 generally performs better on three kinds of work: structured extraction, pipelines where you want predictable behavior, and API use cases with carefully tuned prompts. Your setup touches all three.

The same literalism puts a duty on your prompts. If a rule should cover every field or every record, state that scope outright, since the model will not generalize it for you.